**`stopReason` values `"toolUse"` and `"endTurn"` in MCP sampling**

`stopReason` is a field of the result that a client returns in Model Context Protocol (MCP) sampling, the feature that gives servers LLM generations. With tools in play, `"toolUse"` marks a result in which the LLM requests tool calls, and `"endTurn"` marks the final text response:

```json
{
  "role": "assistant",
  "content": {"type": "text", "text": "Paris has slightly warmer and drier conditions today."},
  "model": "claude-3-sonnet-20240307",
  "stopReason": "endTurn"
}
```

The server then processes that result and may continue the conversation. Tool use requires the `sampling.tools` client capability. Sampling is deprecated as of protocol version `2026-07-28`; new implementations SHOULD NOT adopt it.